**The 200-line, 25KB limit on subagent memory in Claude Code**

Two hundred lines, with a cap of 25KB, is how much of its memory index a Claude Code subagent receives in its system prompt when it runs, counted from the top of the file. You don't have to write that index, because the subagent makes it and keeps it current as a guide to its saved notes. The file is `MEMORY.md`, under `.claude/agent-memory/<agent-name>/`.